To prevent accidental organization-wide changes, admins who choose Connect all or Disconnect on a GitHub installation in admin settings are now shown a confirmation dialog first. In Slack channels, a scheduled routine's run is no longer limited to posting a fresh top-level message and may answer inside an existing thread. The Claude Code changelog lists both updates under version 2.1.269 for Claude Tag.